Clarity and directness form a general principle for prompting current Claude models, including Claude 4.6 and later models and Claude Haiku 4.5. Applying it means stating specifically what output you want, down to format and constraints. It also means requesting explicitly anything that goes beyond what the task strictly requires, since a vague prompt leaves Claude to infer that wish. Anthropic names the principle "Be clear and direct."